A missed click in a Claude computer use integration can come from a resize bug, a coordinate-scaling bug, or a genuine model error. The quickest way to tell them apart, in Anthropic's view as of May 13, 2026, is to upload an image, have the model point at a target, and view its predicted coordinates drawn at display and native resolution. This helps most when a customer reports bad clicks and the failure needs reproducing in isolation.

```
uvicorn localize.server:app --reload --port 8001
```

The command starts the localization playground in Anthropic's computer use reference implementation.